**Q: Reviewing a teammate's table of Claude configurations with one cost number per row. What should I ask for before approving it?**

Ask for the billing basis of every row: whether each cost came from the eval harness's ledger or from Claude API billing. The two can count cache reads and writes differently, so one run may carry materially different costs depending on the accounting. A row without its basis can't be compared safely with the others.

Then ask for ratios between configurations priced on the same basis. A statement such as "this model and effort combination costs a given fraction of the incumbent, both on the harness ledger" holds up better than absolute dollar amounts. Absolutes should wait until someone has checked how the ledger prices cached tokens.